"Best practices for getting started with Claude Cowork" is an article by Austin Lau, growth marketing lead at Anthropic, dated June 3, 2026. It covers three subjects: when to use Claude Cowork, how to decide which workflows to delegate to it, and the concrete steps for getting started. Lau draws the examples from his own marketing work at Anthropic.